**Questions and answers: where hooks fit among the Claude Code setups in claude-code-playground**

*Which kinds of setup does the repository collect?*
The `claude-code/` directory of the GitHub repository anthropics/claude-code-playground gives each kind of Claude Code setup its own subdirectory. `hooks/` is for hook examples, `claude-md/` for real `CLAUDE.md` files with commentary, `settings/` for `settings.json` examples, `workflows/` for end-to-end personal setups that combine those three, and `mods/` for plugins that change what Claude Code does or draw their own UI.

*Is anything planned that links `CLAUDE.md` and hooks?*
The README in `hooks/` named one such entry as "coming soon". It described a hook setup that reads a user's `CLAUDE.md` and flags the rules in it that would be more reliable as hooks.

*How do I find everything belonging to one hook?*
Open that hook's folder, since `claude-code/hooks/` keeps a separate folder for each hook. The script or scripts are there, next to the `settings.json` snippet that registers the hook and a README.

*What does a hook's README tell me?*
It follows `_template/README.md` and covers three points: the hook's function, the reason it was written and the things to watch out for. Every entry under `claude-code/` follows that template and also the pre-flight checklist in `_template/PREFLIGHT.md`.

*Are these the hooks the team recommends?*
No. The hook examples, along with the other setups under `claude-code/`, are team members' personal configurations. They are shared as-is and are explicitly not recommendations.